**Q: I once misspelled a hook event in `settings.json` and Claude Code dropped every setting in the file. I've been nervous about editing hooks ever since. Does one bad name still wipe out everything?**

That failure was fixed in Claude Code 2.1.101, released April 10, 2026, which improved settings resilience. After the change, an unrecognized hook event name in `settings.json` no longer caused the entire file to be ignored.

The fix was specifically about unrecognized hook event names, such as your misspelling. It's still worth correcting the typo, because the event name remains one that Claude Code doesn't recognize. To confirm that you're past the old behavior, check your version with `claude --version`.